# Questions about an MCP Inspector Compose file

This Docker Compose file runs the MCP Inspector with persistent, encrypted secrets:

```yaml
services:
  inspector:
    image: ghcr.io/modelcontextprotocol/inspector
    ports: ["127.0.0.1:6274:6274"]
    volumes: ["mcp-inspector-data:/home/node/.mcp-inspector"]
    environment:
      MCP_INSPECTOR_SECRET_KEY_FILE: /run/secrets/mcp_inspector_secret_key
    secrets: [mcp_inspector_secret_key]
secrets:
  mcp_inspector_secret_key:
    file: ${HOME}/.config/mcp-inspector/secret-key
volumes:
  mcp-inspector-data:
```

**Why is no mode specified?** The image defaults to `--web`. It binds `0.0.0.0:6274` and leaves browser auto-open off.

**Which user does the service run as?** It runs as `node`, a non-root user with uid `1000` that is unable to modify the installed package.

**Does that uid affect the key file?** Yes. Without Swarm, Compose secrets are bind mounts that keep the host owner and mode, so the `0600` key file must be owned by uid `1000`. On a Linux host with another uid, run `sudo chown 1000 ~/.config/mcp-inspector/secret-key` instead of relaxing the mode.

**What do the two top-level blocks do?** The `secrets` block declares `mcp_inspector_secret_key` and ties it to the key file on the host, which the service lists under its own `secrets` and locates through `MCP_INSPECTOR_SECRET_KEY_FILE`. The `volumes` block declares `mcp-inspector-data`, the named volume mounted on the directory that holds the server list, OAuth state and secrets.

**Can `127.0.0.1:` be dropped from `ports`?** It must stay. Publishing without it uses every host interface, which places a backend that spawns processes, and the page disclosing its token, on the local network.